**One long Claude Code session for everything?**

*I keep a single Claude Code conversation going all day: bug fix in the morning, docs after lunch, then a build script. More history means Claude knows more, so that's a plus, isn't it?*

Not for unrelated tasks. When you switch to work that has nothing to do with what came before, run:

```
/clear
```

Leftover conversation hurts in two ways. It occupies room in the context window, the space holding everything Claude knows about the session, and so crowds out the files the next task needs. It also costs tokens on every message you send. In your day, that means running `/clear` after the bug fix and again before the build script.